**Where the SDK finds its token for flagged messages**

You don't pass the `flagged_messages:read` token in code when reading the flagged messages of a Safety Case on Claude Platform. The SDK and the CLI pick it up from your sign-in or from your federation settings. A leftover credential variable in your shell can take precedence over it, though. Before calling the Safety Cases API (beta) for a message, unset every variable that overrides the token, including `ANTHROPIC_AUTH_TOKEN` and `ANTHROPIC_API_KEY`.